Priya, a school librarian, opens a chat with an AI assistant and types "help me with the reading program." The replies are tidy but miss the point, and she realizes she hasn't decided whether she wants more sign-ups, better book lists or a new schedule. What she skipped is Problem Awareness, one of the three components of the Delegation competency in Claude Academy's AI Fluency Framework Foundations course. Delegation is deciding how to split work between yourself and AI, and Problem Awareness means clearly understanding your goals and the nature of the work needed to achieve them before involving AI. The order matters in that definition: the understanding comes first. Priya can close the chat, write down that her goal is more sign-ups among reluctant readers, list the work this involves, and only then bring AI in.